A data engineer at a furniture retailer pulls product records from a supplier page by page. The nightly total comes up short, and no error appears anywhere.

Anthropic's article "Fix software bugs faster with Claude" (October 28, 2025) suggests asking Claude to identify failure modes early, before diving into code. Failure modes here are the scenarios that trigger specific errors, such as timeouts, rate limiting or missing fields. The advice concerns Claude.ai, where the article names Claude Sonnet 4.5 as the model.

The article's example prompt matches his case: "What could cause pagination to silently drop results in this API call?" In that example, Claude outlines common culprits like cursor mishandling, connection limits and race conditions. The stated benefit is a focused set of issues to investigate instead of hunting blindly.